# Code review: a shell script that fetches project tags

A colleague submitted this call to Get Project Tags, the Claude Admin API endpoint that returns one project's tags. The feature is in beta for eligible Claude Enterprise organizations.

```bash
curl https://api.anthropic.com/v1/organizations/apps/projects/$CLAUDE_PROJECT_ID/tags \
    -H 'anthropic-version: 2026-10-21' \
    -H "Authorization: Bearer $ANTHROPIC_API_KEY"
```

**Blocking: the beta header is absent.** As written, the request comes back as `404`, which is how the endpoint responds when `anthropic-beta: ce-project-tags-2026-10-09` is left out. The same status goes to organizations that don't have access to project tags, so a `404` that remains after the fix is a reason to check the organization's access.

**Question: which key is in `ANTHROPIC_API_KEY`?** Please confirm that it's an organization-level Admin API key and that `read:project_tags` is among its scopes.

**Question: where does `CLAUDE_PROJECT_ID` come from?** It fills `claude_project_id`, the only path parameter. The script's notes propose fetching a list of projects from the project tags endpoints first, but those endpoints don't list projects, so the ID needs another origin. The notes also suggest splitting the ID into parts. Drop that step, because the ID is an opaque string and should be sent as received.

**Fine as is: `anthropic-version`.** This header is optional here, and `2026-10-21` can stay.

The corrected command:

```bash
curl https://api.anthropic.com/v1/organizations/apps/projects/$CLAUDE_PROJECT_ID/tags \
    -H 'anthropic-version: 2026-10-21' \
    -H 'anthropic-beta: ce-project-tags-2026-10-09' \
    -H "Authorization: Bearer $ANTHROPIC_API_KEY"
```